`determination_made_at` is described by the supplier-caused flag contract, in Anthropic's claude-for-manufacturing plugin, as the field most likely to be dropped and the one that cannot be recovered. It is the middle of Chain 5's three timestamps and separates investigation time from handoff time. Without it, the two segments of the chain's metric collapse into a single number, and the handoff dead time that Chain 5 eliminates becomes invisible behind an investigation that legitimately takes weeks.